**Q:** Our security reviewer flagged async tools on the Claude Messages API as riskier than normal tool calls. It's the same tool returning the same data, so what's different?

**A:** The timing is different. With async tools, your application answers a slow call right away with a `tool_result` block whose `status` is `"running"`, and it sends a second `tool_result` for the same call once the work is done. Other tool calls and messages can land in between, so the real result can appear much later in the conversation than the call that asked for it. That gap raises the chance that someone can use prompt injection, meaning planted text that tries to redirect Claude, to make fake text look like the tool's result. Your reviewer's concern is valid even though the tool's definition hasn't changed.